**Q: How do I hook Claude up as the LLM for a LangChain RAG agent in Python? And can I make it faster?**

Use the `ChatAnthropic` class from the `langchain_anthropic` package, which requires a Claude API key. The Claude Cookbook tutorial "Claude RAG agents with LangChain v1" (published March 14, 2024, pinned to `langchain-anthropic==0.1.4`) sets up its chat completion LLM this way:

```python
from langchain_anthropic import ChatAnthropic

ANTHROPIC_API_KEY = "<YOUR_ANTHROPIC_API_KEY>"

llm = ChatAnthropic(
    ANTHROPIC_API_KEY=ANTHROPIC_API_KEY,
    model_name="claude-opus-5-5",  # change "opus" -> "sonnet" for speed
)
```

The model is `claude-opus-5-5`, passed through `model_name`. On your speed question, the code comment suggests changing "opus" to "sonnet" in that name.